Analyzing earnings transcripts and building complex valuation models mark the range of financial reasoning tasks on which one Claude model outperformed its competitors, as reported in Anthropic's financial services guide to building autonomous AI agents. The guide ties that finding to top performance on the Finance Agent Benchmark. The model that it credits with the result is Claude Opus 4.1.